Fatima, a systems administrator at a regional news outlet, plans to script her organization's workload identity setup with Anthropic. She already has an admin credential saved in her tooling and assumes it will work for these calls too.

That assumption doesn't hold. In Anthropic's beta Organization API, the endpoints for federation issuers, federation rules and federation rule workspaces require an OAuth access token with the `org:admin` scope, and Admin API keys are not accepted. This covers paths under:

```
/v1/organizations/federation_issuers
/v1/organizations/federation_rules
/v1/organizations/federation_rules/{federation_rule_id}/workspaces
```

The requirement applies to read calls such as listing as well as to creating, updating and archiving. Fatima needs an `org:admin` token, which comes from `ant auth login --scope org:admin` or from a workload identity federation (WIF) rule.